A summary for the site owner and WebMCP registration code are two things a user can ask Claude to make from a page's build plan for AI agent readiness. The summary covers the plan, while the code is made from the tools that the plan recommends adding. The plugin behind the plan reviews one public HTTPS page, and its Claude marketplace listing presents the result as a build list going beyond a free scan score. Its name is WebMCP Evaluator.